At a meetup, a developer demos a board-game rules assistant whose agent pings his server when it finishes thinking. Someone in the audience notices that the pings contain little more than an event type and an ID, and asks whether that means nothing is kept on Anthropic's side.

The pings are Claude Managed Agents webhooks, a beta feature on the Claude API and Claude Platform on AWS, and the answer is no. Deliveries are small so that retries don't carry stale data; the size says nothing about retention. Managed Agents, webhooks included, is not eligible for zero data retention (ZDR). One exception exists: self-hosted Managed Agents under Legacy ZDR. A session, meaning a long-running interaction with an agent, is a stateful resource, and its transcript persists until the developer deletes it. Unless the rules assistant is self-hosted under Legacy ZDR, the accurate reply is that ZDR doesn't apply to it.